**Q: Checking my understanding of the Zoom Video SDK for Windows: the session object returns me separately from the list of remote participants, correct?**

Correct. `IZoomVideoSDKSession`, obtained with `sdk->getSessionInfo()`, returns the current user through `getMyself()` and all remote users through `getRemoteUsers()`. The host has a getter too, `getSessionHost()`. Both `getMyself()` and `getSessionHost()` return an `IZoomVideoSDKUser*`, while `getRemoteUsers()` returns an `IVideoSDKVector<IZoomVideoSDKUser*>*`.

The Windows API reference in the Zoom plugin of Anthropic's knowledge-work-plugins repository also lists three string getters on the session: `getSessionName()`, `getSessionID()` (the unique session ID) and `getSessionPassword()`. Each returns a `const zchar_t*`.

```cpp
IZoomVideoSDKSession* session = sdk->getSessionInfo();
IZoomVideoSDKUser* me = session->getMyself();
IVideoSDKVector<IZoomVideoSDKUser*>* others = session->getRemoteUsers();
```